**`MessageParam.ofUser` in Anthropic's Java SDK v3 for the Claude API**

`MessageParam.ofUser` is a factory method that creates a user message for a Claude API request in v3 of the Java SDK, the major version that sends API version `2026-10-21`. Its two companions, `ofAssistant` and `ofSystem`, create messages for the other roles. These methods take over from `MessageParam.builder()` and `toBuilder()`, both of which existed in v2 and are absent from v3.

```java
MessageParam message = MessageParam.ofUser("Hello, Claude");
```

The role is fixed by the method name, so there is no separate `.role(...)` call.